An ampersand belongs on just one of the three inner structs when a Go program configures tool-result clearing, a beta context edit on the Claude API. The pointer goes on `BetaInputTokensTriggerParam`, which fills the `OfInputTokens` variant of the `Trigger` union. `BetaToolUsesKeepParam` and `BetaInputTokensClearAtLeastParam` are plain struct values with no wrapper, set on `Keep` and `ClearAtLeast`. All three store their number in `Value`, and the enclosing Anthropic Go SDK type is `BetaClearToolUses20250919EditParam`.

```go
edit := &anthropic.BetaClearToolUses20250919EditParam{
    Trigger: anthropic.BetaClearToolUses20250919EditTriggerUnionParam{
        OfInputTokens: &anthropic.BetaInputTokensTriggerParam{Value: 30000}, // example
    },
    Keep:         anthropic.BetaToolUsesKeepParam{Value: 3},               // example
    ClearAtLeast: anthropic.BetaInputTokensClearAtLeastParam{Value: 5000}, // example
}
```